# The Life of a Web Search Call in the Claude API, Stage by Stage

Web search is a server tool: the Claude API executes it inside a server-side agentic loop. A call passes through four stages.

**1. Validation.** The `allowed_callers` field says who may invoke the tool: Claude itself (`"direct"`), code inside a code execution container (such as `"code_execution_20260120"`), or both. Omit it and the version decides. Versions before `_20260209` default to `["direct"]`, and the `_20260209` versions default to the code execution caller only. On a model without programmatic tool calling support, the `_20260209` versions need this form, or the API returns a validation error telling you to set the field:

```json
{
  "type": "web_search_20260209",
  "name": "web_search",
  "allowed_callers": ["direct"]
}
```

The setting confines the tool to direct calls and bypasses the internal code execution step.

**2. The call.** When you stream, server-tool events share the ordinary server-sent events (SSE) flow. A directly called `server_tool_use` block opens with `content_block_start` and continues with `input_json_delta` events, just as a client `tool_use` block does.

**3. The result.** One `content_block_start` event holds the entire result block, and no deltas follow. Certain tools use event names of their own.

**4. The stop.** A long-running turn may end with `stop_reason: "pause_turn"`. In a batch request the loop works the same way as in a synchronous one, with a higher iteration limit per turn, and reaching that limit yields `pause_turn`. A follow-up request carrying the returned content continues the turn. Where the request enables the Resumable Messages beta, the continuation goes in a later batch, with the resumption token sent alongside the paused content.